# Test plan for an async tool loop on the Claude API

Async tools let an application answer a slow custom tool call with a running result and send the output later as a late result. The cases below exercise timing paths that are easy to miss. Each uses a fake job runner and canned responses.

**Case A: output during a request.**
Setup: a job finishes while a request to Claude is in flight.
Expected: the loop holds the output and includes it in the message after that request's response.

**Case B: backlog for one call.**
Setup: three late outputs pile up for one `tool_use_id`.
Expected: a single `tool_result` block whose texts are separated by line breaks and whose `status` comes from the newest output. If the call's first running result is involved, the late outputs aren't folded into it.

**Case C: a job that hangs.**
Setup: Claude returns `end_turn`, and the job never reports.
Expected: the loop waits up to a limit that the application defines, then ends the running calls. Also assert that the configured limit exceeds the duration of the slowest tool.

**Case D: risky call after a late result.**
Setup: following `end_turn`, the loop sends a `user` message with late results, and the canned response calls a payment tool.
Expected: the approval check doesn't treat that message as the user's consent. Add a variant in which the response ends the turn again, which is equally valid.

**Case E: user text on Claude Haiku 5.5.**
Setup: after `end_turn`, a result is ready and the user has written.
Expected: two requests, the result alone first and the user's text after Claude's response. Claude Haiku 5.5 more often disregards a late result that shares a message with the user's text.